Hex is one of the listings in the plugins section of the Claude marketplace. Its job is to link Claude with a user's Hex workspace, and once that link exists, the user can get data insights without leaving Claude. The listing carries the tagline "Answer questions with the Hex agent" and offers an "Add to Claude" button, which opens in a new tab.